Stored files do not yet give members working skills. After an upload through the Claude Plugins API, a version's skills must also be registered with claude.ai before members can use them. An upload to a pinned plugin, one whose served version has been explicitly chosen, never reports a failure of this step. For an unpinned plugin, a stored upload whose registration did not finish can come back as status `503` with `error_code: "registration_pending"`.